Spec sheets from vineyards in France and Italy pile up at a small wine importer, and staff retype the alcohol levels, harvest charts and tasting tables into a product database by hand. The developer on the team first tried a text-extraction script, which ignored every chart and label image.

PDF support in the Claude API fits this job, because Claude can be asked about any text, pictures, charts and tables in a PDF that you provide. Two of its typical uses match the importer directly: helping with document translation, and converting document information into structured formats. Analyzing financial reports with their charts and tables, and extracting key information from legal documents, are other common uses.

The developer sends each sheet through the Messages API in a `document` content block, followed by a text block asking for an English translation and the fields the database needs.